**Adjusting servings and cooking step by step with Claude**

Someone cooking for more people than a recipe assumes can change the serving count directly in Claude's answer, and the measurement units can be changed there too. For guidance through the cooking itself, a click on "Get cooking" opens a step-by-step walkthrough. These controls are part of the recipe card, a visual format that the Claude apps can show on web and desktop when web search is enabled. Claude for iOS and Android doesn't render the card, so mobile users get the same recipe information as text.